**Looking at an `mcp_servers` entry in Claude Managed Agents, I see type, name and URL. So where does authentication come in?**

It comes in on the session. The agent definition declares which MCP (Model Context Protocol) servers exist:

```json
"mcp_servers": [
  { "type": "url", "name": "github", "url": "https://api.githubcopilot.com/mcp/" }
]
```

Credentials are kept in a vault, which covers MCP auth and environment variables. You pass vault IDs in the optional `vault_ids` field of the CreateSession request:

```json
{
  "agent": "agent_abc123",
  "environment_id": "env_abc123",
  "vault_ids": ["vlt_abc123"]
}
```

So `mcp_servers` goes in CreateAgent and `vault_ids` goes in CreateSession. An agent can declare up to 20 servers, each with a unique name. Both calls belong to the Managed Agents beta and use the `anthropic-beta: managed-agents-2026-04-01` header.